**Surviving a process restart while serving Managed Agents tools**

A restarted Python process remembers nothing about pending tool calls, and the reference loop for Claude Managed Agents (Python 3.11+, `anthropic` 2.19.0+) doesn't need it to. Each connection starts from empty IDs, calls and states and refills them from the full event history returned by the beta `sessions.events.list` method. A tool that was running when the process died runs again, so tools must be safe to repeat. Rebuilding is skipped, and the loop exits, when `sessions.retrieve` reports the status `"terminated"`.

```python
status = (await sessions.retrieve(session.id)).status
```